Airfield Directory, a Claude marketplace plugin for general aviation pilots, delivers live weather in the METAR and TAF formats. METAR is the aviation format for observed conditions, and TAF is the format for aerodrome forecasts. According to the plugin's listing, this weather comes with crosswind analysis specific to each runway and with hazard decoding. Users can also view live airfield webcams through the plugin.